The collector at Yusuf's podcast platform crashed over a holiday and nobody noticed. It is running again, yet no Claude spans arrive. He also wants to know exactly how long an outage can last, so that he can hard-code the number in an alert.

The Claude API probably disabled his telemetry destination, the OpenTelemetry endpoint registered under the beta organization endpoints. When deliveries fail with no successful delivery in between for longer than a threshold, the destination's `state` becomes `disabled` with reason `sustained_failure`. If the most recent failed delivery failed with an invalid address, such as a hostname that doesn't exist, the reason is `invalid_address` instead.

Yusuf shouldn't hard-code a duration. Anthropic configures the threshold, and it is not part of the API contract. His alert can check `state` and its `reason` instead.